Subscribers to Arjun's recipe service upgrade their plan on a web page. His Model Context Protocol (MCP) server holds everything until payment finishes, and it hangs whenever someone wanders off mid-checkout.

URL mode elicitation, the MCP feature that directs users to an external page, is not meant to work that way. In SEP-1036 (created 2025-07-22), the server does not block waiting for the elicitation to complete. These flows are asynchronous, or "disconnected", by design. Payment flows and external authorization can take minutes or more, and some never complete because the end-user abandons them.

Arjun's server should send the `elicitation/create` request with `mode: "url"` and stop waiting on the outcome. When the checkout does finish, the server SHOULD send `notifications/elicitation/complete` to the client that initiated the elicitation request. SEP-1036 describes the design as accepted at Final status, and the current MCP specification reflects later changes.